**Q: Half of our marketing group writes in French and German day to day. I was counting on Adobe CX Enterprise Coworker handling those languages as well as it handles English. Will it?**

Don't count on that. The Claude marketplace listing for Adobe CX Enterprise Coworker has a Language Support note that reads: "AI Assistant is currently supported in English only." It then warns that non-English inputs may produce inconsistent or erroneous results. French and German prompts are non-English inputs, so that warning applies to them. The word "currently" marks this as the state of support at the time of the listing. For your group, English is the supported language for requests to the plugin, whether they concern insights, customer experience analysis or marketing tasks in Adobe CX Enterprise.